**Going from written code to a merged pull request in one place**

Closing the development loop, so that a developer writes code and merges the pull request without changing tools, was Anthropic's stated aim for a release dated February 20, 2026. Anthropic described the benefit as spending "less time on the toil around code and more time on the parts you enjoy." The features behind that aim were previews of running apps, automated code review, automatic fixing and merging of pull requests, and moving among desktop, mobile and the CLI (command-line interface). All of them arrived as updates to Claude Code on desktop.